**Q: How does the Zoom Meetings API handle people registering for a recording? I need to list them, add them and change their status.**

Recording registrants are managed under `/meetings/{meetingId}/recordings/registrants`, in the Cloud Recording tag. The Zoom plugin's Meetings reference in anthropics/knowledge-work-plugins lists five operations:

```
GET   /meetings/{meetingId}/recordings/registrants
POST  /meetings/{meetingId}/recordings/registrants
GET   /meetings/{meetingId}/recordings/registrants/questions
PATCH /meetings/{meetingId}/recordings/registrants/questions
PUT   /meetings/{meetingId}/recordings/registrants/status
```

GET on the base path lists recording registrants (`meetingRecordingRegistrants`), and POST creates one (`meetingRecordingRegistrantCreate`). On the `questions` path, GET reads the registration questions and PATCH updates them. The PUT request on `status` updates a registrant's status (`meetingRecordingRegistrantStatus`).